**Changing the active browser tab**

Browser actions that carry no `tab_id` apply to the active tab in the Claude platform's beta Messages API browser toolset. Changing which tab holds that role is the job of `switch_tab`. Its `tab_id` string is required, and the tab it names becomes active. In the tool use block below, both identifiers are placeholders:

```json
{
  "type": "tool_use",
  "id": "example_id",
  "name": "switch_tab",
  "toolset_name": "browser",
  "input": {"tab_id": "<tab id>"}
}
```